After a Claude Managed Agents session finishes its work with a user's vault of credentials, the transcript does not disappear by itself. It remains until you delete it, since sessions in this beta product are stateful resources. The data handling status of Managed Agents and vaults is in line with this: apart from self-hosted Managed Agents under Legacy ZDR, they are not eligible for zero data retention (ZDR).